A fundraising coordinator at an animal shelter sent three donation appeals through Poptin last month. Her board meets on Thursday and will ask how the emails did. She also wants to look over the saved segments in her account before planning the next appeal.

Both jobs fall to `analyze-poptin-email-campaigns`, one of two skills in the Email Campaigns & Newsletters - Poptin plugin on the Claude marketplace. This skill reviews Poptin email campaign performance and inspects saved segments, and it does so using the connected Poptin account. The plugin's connector, Poptin Email Campaigns, connects to `mcp.popt.in`.

Writing or sending the next appeal is a different job. The plugin assigns creating, editing, sending and scheduling campaigns to its other skill, `manage-poptin-email-campaigns`.